"Show me all the ways to fix color," says a user of a photo editing assistant. The app has 18 color tools hidden in a catalog that Claude looks through, but the logs show only five coming back. The developer suspects that the other 13 are badly described.

The descriptions may be fine. With the tool search tool in the Messages API, each search returns up to 5 matching tools by default. The number can change through the `limit` field, which Claude sets in its own search input and which accepts any integer from 1 to 10,000. A regex search sized for this catalog has input like this:

```json
{"pattern": "color", "limit": 20}
```

Checking the logged `server_tool_use` block shows whether Claude set `limit`. A wider search has a cost, because every definition that it loads counts as input tokens.